A help widget inside an accounting product sends the same long user guide with each customer question. The guide rarely changes, yet the team waits and pays for it on request after request.

Prompt caching in the Claude API applies to `search_result` blocks, the content blocks that let Claude cite your own material by `source` and `title`. To cache one for reuse across requests, add `cache_control` directly on the block, next to `citations`:

```json
{
  "type": "search_result",
  "source": "https://docs.company.com/guide",
  "title": "User Guide",
  "content": [{ "type": "text", "text": "..." }],
  "citations": { "enabled": true },
  "cache_control": { "type": "ephemeral" }
}
```

Caching the guide this way reduces cost and latency on repeated requests, and citations stay enabled on the same block. Prompt caching has requirements of its own, including minimum cacheable lengths, which the team should check against the guide's size.